The `review-issue` command, defined in `.claude/commands/review-issue.md` in Anthropic's claude-cookbooks GitHub repository, reviews a GitHub issue and helps draft a response to it. Its Response Tone Guidelines set the manner of those drafts. They instruct Claude to "be professional, friendly, and concise" and to "thank contributors for their engagement" when it writes a reply.